**Welcome to the worker team: what lands on your desk**

You are joining the group that runs our self-hosted sandboxes for Claude Managed Agents (beta). A sandbox is where the agent's tool calls execute on our infrastructure, and a worker is the process that takes work from the environment's queue and runs those calls. This note explains which problems get routed to you.

Anthropic handles the pieces it operates, and it does so in every environment: the integrity of sessions and the work queue, multitenant isolation, and agent-context minimization. Because we self-host, the image, the runtime, the network, the credentials and the data on our machines belong to us. Three of these will fill most of your first month.

**The image.** Nobody at Anthropic inspects or verifies our sandbox image, so a weak build ships unless we catch it. When you review an image change, check that the sandbox runs as a non-root user, keeps a read-only root filesystem, and drops the Linux capabilities it has no use for.

**The firewall.** What a sandbox can reach over the network is set by our VPC and firewall rules. Requests to open outbound traffic should name the endpoint and the tool that requires it. With no egress limits, a compromised tool execution could contact arbitrary external hosts.

**The logs.** Conversation content and tool outputs travel through our workers and remain in our environment. After delivery, Anthropic cannot see what the worker does with that content. Keeping it, redacting it or deleting it according to our own policies is work that we build and run.